**Three ideas, three rounds**

To save time, the engineer behind a Claude-powered fitness coaching app bundles her ideas into a single pull request: a different model, a lower effort level and a rewritten system prompt. If the eval then shows lower cost and a small quality drop, she will have no way to tell which edit caused either movement, or which one to revert.

A Claude cost-reduction search avoids this with one lever per round and a frozen arm. A lever is one axis of change, such as the model, the effort setting or the prompt. Each round moves exactly one of them while the rest stays fixed. She splits the pull request into separate rounds and runs the eval after each. A win or a regression can then be attributed to the single axis that moved.